**Q: When Claude answers me aloud, the audio stutters and sometimes drops out partway through a sentence. What should I look at on my end?**

Choppy or clipped responses in Claude's voice mode call for three checks.

Look at your internet connection first, since voice mode works best when the connection is stable. Next, close any other apps that might be using significant system resources on your device. Finally, check your battery level. Voice processing draws more power than text does, so make sure the device has enough charge for a spoken conversation.